**Design note: what file copying costs a Kubernetes deployment of self-hosted Claude Managed Agents**

*Context.* The Files API is in preview on a self-hosted Claude Managed Agents server. To place attached files in a sandbox and collect an agent's outputs from it, a Kubernetes deployment has to turn on copying. That decision affects capacity and the upgrade routine.

*Pod limits.* Copying is done by an additional container in every sandbox pod. It raises the pod's limits by 0.5 CPU and 128 MiB of memory. Because the increase applies per pod, ten sandbox pods add 5 CPU and 1,280 MiB to the total of their limits.

*Workspace size.* Two settings in each environment's sandbox values file matter. `sandbox.files.enabled` must be `true`. `sandbox.workspace.size` must cover three things together: the files attached to a session, the outputs that the agent writes, and the working directory. A size estimated from the working directory alone leaves out two of the three.

*Image prerequisite.* Rebuilding sandbox images comes before enabling copying. Every sandbox image needs the scripts and the `ant` version that ship in the release's archive, and custom images are no exception. If an earlier image remains in use, new sandbox pods are unable to run sessions at all, whether or not those sessions use files.

*Upgrade obligation.* The extra container runs from the `cma-filesync` image. With copying on, sandbox pods can't start without that image, so each upgrade has to include building it again from the new release's archive. Add that build to the upgrade checklist next to the other images.